**Q: What can go into an @Claude identity profile?**

Five things, according to the `config-guide` skill of the `claude-tag-troubleshoot` plugin, which defines an identity profile as a named, reusable bundle of policy for @Claude:

1. **Network rules** are ordered allow/deny entries for outbound traffic.
2. **Credentials** are secrets, such as API keys and OAuth tokens, made available to the session's tools.
3. **GitHub repository permissions** give read, and optionally write, access to specific repositories.
4. **Plugins** attached to the profile load in every session it applies to.
5. The **instructions addendum** is optional free text appended to the system prompt.